**I see `mcp-proxy` in the tunnel stack and I assumed it was a config slot for our company proxy. And once our proxy breaks TLS, it sees the MCP payloads, correct?**

Both assumptions are mistaken. In a Claude Enterprise MCP tunnel, `mcp-proxy` is a component that belongs to the tunnel stack. Your network's HTTP forward proxy is a different system, which the stack can use for its connections to Anthropic.

As for payloads, an inspecting forward proxy opens the outer connection only. Inside it runs a second TLS session whose endpoints are Anthropic and `mcp-proxy`, and MCP requests and responses travel in that session, so the forward proxy can't read them. Inspection does expose other things: the setup token and, if every connection is inspected, the connect token and your tunnel hostnames.